**New to evals here. Before I spend money running Claude on my test set, is there a quick way to confirm the cases can be passed at all?**

Yes. Take a case's reference solution, also called the gold answer, and run it through the grader as if the model had produced it. It should pass. Every case should ship with at least one gold answer that does, and a spot-check on some cases shows whether yours hold up.

Keep this check in mind once results arrive, too. When a case shows a 0% pass rate across all variants you tried, it is more often broken than hard. Grade the reference before concluding that the task is beyond the model.